**How should Claude work in channels with guests**

**How should Claude work in channels with guests** is a Claude Tag setting on the **Advanced** tab of a channel's page. By default, Claude is off in any channel that includes a Slack guest. When limiting Claude to chosen channels, an admin must also set this to **Full access** or **Channel only** for any chosen channel that has guests. The same applies to a chosen Slack Connect channel, meaning one shared with another company. The channel's **Enable Claude Tag in this channel** switch isn't enough for either type.